**What users need for a marketplace on a company GitHub host**

When a company keeps its Claude Code plugin marketplace on its own GitHub instance, the requirement falls on each user's computer: `git` on that machine must be able to access the instance. Claude Code brings no git token, so it cannot make up for missing access. This applies to marketplaces on GitHub Enterprise Server, which users add by full URL rather than by the github.com-only `owner/repo` shorthand.